A real-estate analytics dashboard shows a hard-coded "Working..." banner while its agent pulls comparable sales. The developer would like to replace it with a live feed of what the agent has found so far.

Claude Fable 5.2 writes such updates between tool calls and returns them as `thinking` blocks, but the default `thinking.display` of `"omitted"` leaves their text empty. Two other values fill it in:

- `display: "updates"` returns a short summary of each update. It is in beta and needs the `thinking-display-updates-2026-08-18` header.
- `display: "summarized"` returns the updates together with summarized reasoning.

For a compact activity feed, `"updates"` is the closer match. A panel that also shows the model's summarized reasoning calls for `"summarized"`. With either value, the client has one more job: render the `thinking` blocks that arrive between tool calls whenever their text is non-empty.